**A teammate's lead config has three entries under `subagents` but one under `workflows`. Typo? This is Claude Managed Agents, Python.**

That can be deliberate, because the two `predefined_agents` lists need not match. An engineering lead in a multiagent session (beta) can be set up like this, where `reviewer` and `test_writer` are previously created agents:

```python
multiagent={"type": "multiagent_20261001",
            "subagents": {"type": "enabled",
                          "predefined_agents": [reviewer.id, test_writer.id, {"type": "self"}],
                          "inline_agents": {"type": "disabled"}},
            "workflows": {"type": "enabled", "predefined_agents": [reviewer.id],
                          "inline_agents": {"type": "disabled"}}}
```

In threads, this lead can spawn the reviewer, the test writer or a copy of itself. Workflow runs have a narrower job: the lead's `system` prompt says to start one when a change touches more files than three reviewers can cover, giving each file to a reviewer. The `workflows` list mirrors that instruction, so the reviewer is its only entry.